A vice president of engineering needs a number for a budget request. She wants to show that another company shipped code faster with Anthropic's models on Google's cloud, and her security colleague wants to hear that speed was not the only result.

Anthropic's Claude on Google Cloud page quotes Gunjan Patel, Director of Engineering, Office of the CPO, with a figure: "With Claude running on Vertex AI, we saw a 20% to 30% increase in code development velocity." Patel added that running Claude on Google Cloud's Vertex AI "not only accelerates development projects, it enables us to hardwire security into code before it ships." The first statement gives the vice president her number, and the second speaks to her colleague's concern. The 20% to 30% range is what Patel reported for his own company, so her request should present it as one customer's result.